**Reading an outcome's grading instructions in Managed Agents**

Grading instructions for an outcome in a Managed Agents session (beta, Claude API) exist in a file variant and a text variant. At present the server resolves a file-based one to its text content, so a parser that expects only text could seem sufficient. That resolution is only the current behavior, and client code should accept `BetaManagedAgentsFileRubric` as well as `BetaManagedAgentsTextRubric`. Either type can be the value of the `rubric` field on the `user.define_outcome` event that List Events returns.